`/phone/users/{userId}` is the Zoom Phone API path for one user's profile, which `GET` reads and `PATCH` updates. The partner-built Zoom plugin's Phone reference shows the same pair of methods on two paths below it: `settings` for the user's profile settings, and `policies/{policyType}` for a user policy of a given type.

```
GET   /phone/users/{userId}                         phoneUser
PATCH /phone/users/{userId}                         updateUserProfile
GET   /phone/users/{userId}/settings                phoneUserSettings
PATCH /phone/users/{userId}/settings                updateUserSettings
GET   /phone/users/{userId}/policies/{policyType}   GetUserPolicyDetails
PATCH /phone/users/{userId}/policies/{policyType}   updateUserPolicy
```